**Q: I administer Claude Code for my team. After an upgrade, an MCP server from `managed-mcp.json` started loading even though it isn't in our allowlist. Bug?**

It may be a deliberate change from Claude Code 2.1.305. That release changed `allowedMcpServers`, the allowlist setting, to stop filtering one kind of server: stdio servers in `managed-mcp.json` that use `${VAR}` only in `env`. The changelog warns that such a server which your allowlist left out "now loads on upgrade".

Check whether your server meets all three conditions: it is defined in `managed-mcp.json`, it is a stdio server, and its only use of `${VAR}` is in `env`. If it does, leaving it out of `allowedMcpServers` no longer blocks it. Use `deniedMcpServers` to keep it off.